**My library logs in on startup and gets a token back. Safe with a vault?**

*So our vendor's client takes a secret, trades it for a session token and uses that afterwards. The secret is vaulted in Claude Managed Agents, which I figured covers everything downstream.*

It covers the outbound direction only. An environment-variable credential replaces the sandbox's placeholder with the real secret as a request leaves, and nothing redacts what comes back. When a client exchanges the secret for a session token, as in an OAuth client-credentials grant, that token arrives in the sandbox unredacted, where code the agent runs can read it.

Keep the exchange out of the sandbox. Perform it in your own application and store the resulting token in the vault in place of the original secret, so the sandbox again holds only a placeholder.